A developer on a veterinary-clinic scheduling tool asks for just agent names and gets entire records back, with no error. The command has a misspelled field:

```bash
ant beta:agents list --transform nmae --format jsonl
```

In the `ant` CLI for the Claude API, `--transform` applies a GJSON path expression to each item of a list individually. If the expression matches nothing in an item of a list or a stream, that item prints in full and the command doesn't fail. An exit-code check therefore won't catch the mistake, and the full records are the clue. Changing the path to `name` fixes this beta agents command. Response bodies behave differently: for a single-resource command, or a list with `--format raw`, an unmatched path makes the command exit with code 1.